**Q: If the employee who triggered an agent session leaves our organization, does the Compliance API drop the record of who started it?**

Attribution survives. In List remote sessions (`GET /v1/compliance/apps/sessions/remote`), `started_by_user` identifies the person who initiated an agent-owned session. Once that person is no longer a member of any organization your key may read, the object is still returned and its `id` stays set. What changes is `email_address`, which becomes null.

So a departed initiator looks like an object with an `id` and a null email, which differs from `started_by_user` being null altogether. That second case means the session is user-owned or the agent session had no human initiator. Key your reports on `id` if you want them to keep working after people leave.